**Briefing: safety controls in the ThunderPhone connector for Claude**

*Subject.* ThunderPhone is a voice AI platform, and its agents answer and place real phone calls. The ThunderPhone connector, available in the Claude marketplace on claude.com, opens a user's ThunderPhone workspace to Claude so that agents can be built, tested and run from there. The controls below are the ones that ThunderPhone's listing states.

*Access.* Sign-in is OAuth 2.1, an authorization standard, with scoped access. Every tool in the connector is limited to the organization that the user approves.

*Actions that wait.* Four actions need a second confirmation step before anything changes:

- deleting an agent
- deleting a phone number
- discarding a draft
- starting a campaign

*Actions that do not wait.* The listing says, "Pausing or stopping a campaign never waits." A campaign therefore takes a second confirmation to begin, while halting one takes no such step.

*Consent.* Claude can use the connector to place outbound calls and to run campaigns, with pause and stop controls. The condition that ThunderPhone attaches is quoted here in full: "Outbound calling requires consent from the people you call." The consent in question comes from the people receiving the calls, and it is a separate matter from the second confirmation that starting a campaign requires.